**Q: My Kotlin MCP tool ends up with a `List<String>` of weather alerts. Can I just return that list from the handler, or do I need to wrap it in something?**

It needs wrapping. A tool handler in the Model Context Protocol (MCP) Kotlin SDK, meaning the lambda given to `server.addTool`, returns a `CallToolResult`. For a successful text result, its `content` holds a list of `TextContent` items. Mapping over your strings produces one text item per alert:

```kotlin
val alerts = httpClient.getAlerts(state)
CallToolResult(content = alerts.map { TextContent(it) })
```

Here `getAlerts` is the weather example server's own helper, which returns `List<String>`. The `CallToolResult` is the last expression of the lambda. The example (kotlin-sdk 0.16.0) passes only `content` on success and sets `isError = true` when reporting a failure such as a missing parameter.